Time to first byte, the wait until a response starts to arrive, includes more work when server-side fallback runs. The feature, in beta on the Claude Messages API, retries a refused request on another model inside one call. If the requested model refuses before producing any output, the declined attempt is counted in the time to first byte, ahead of the fallback model's answer.